**Recording a rival drug's clinical results in asset-comps**

Each clinical result for a competing drug is saved with its context in the asset-comps skill (anthropics/life-sciences on GitHub). CI below means confidence interval.

```json
"primary_endpoint": "[endpoint]",
"population": "[population and line of therapy]",
"comparator": "[comparator]",
"result": "[specific numbers with CI if available]",
"trial": "[NCT# or trial name]",
"head_to_head": "[true/false]"
```

Those fields form an `efficacy` entry in `findings.json`. Adverse events and their incidence, together with the trial or label, population, comparator and `black_box` status, go into the competitor's `safety` object.